**Three small fixes for working in an editor's terminal**

Noor, a bootcamp student, runs Claude Code in Cursor's built-in terminal. Scrolling felt jumpy, she could not find where to turn on vim-style editing, and she waited for long answers to finish before checking her setup.

Claude Code 2.1.116, released April 20, 2026, addressed all three through slash commands:

- `/terminal-setup` began configuring the editor's scroll sensitivity, for smoother fullscreen scrolling in VS Code, Cursor, and Windsurf terminals.
- `/config` search began matching option values, so searching "vim" finds the Editor mode setting.
- `/doctor`, the diagnostic command, could be opened while Claude is responding, without waiting for the current turn to finish.

Noor runs `/terminal-setup`, opens `/config` and types "vim" to reach Editor mode, and calls up `/doctor` mid-answer when something looks wrong.